A patch review that found nothing and a patch review that never saw the change end differently in the Claude Security plugin for Claude Code. The second case arises when the `STAGED` command is refused before the script runs: the reviewer must state that the call was refused and omit the `PATHS:` count line altogether. No other situation permits leaving that line out. In the first case, where the reviewer found no attack path, the reply carries no numbered path lines and closes with `PATHS: 0`. Both rules come from the patch review brief, `patch-review-brief.md`.